Marco, a backend engineer, typed the command to test his Python MCP (Model Context Protocol) server and expected a window to pop up. He got a few lines of terminal text containing two different port numbers, and he isn't sure where to go next.

Those lines are the way into the MCP Inspector, the browser-based debugger included in the Python MCP SDK. Running this command starts a development server and prints a local URL:

```bash
mcp dev mcp_server.py
```

In an example run of Inspector version 1, the terminal reported a proxy server listening on port 6277 and said the MCP Inspector was up and running at http://127.0.0.1:6274. Marco should copy the Inspector URL that his own terminal prints and open it in a browser. His `mcp dev` now starts version 2, which needs Node.js 22.19 or later.